To avoid toy examples that always succeed on the first attempt, Anthropic planted difficulties in the sample data for its Claude Managed Agents cookbook, so that the agent has something to grapple with. One input ties two bugs together, another includes outdated documentation that contradicts the code, and another places a receipt at the very edge of an approval threshold. At least one such trap appears in each fixture (sample input set) of the Managed Agents example data in the claude-cookbooks repository.